**Handover note for the next maintainer of our Managed Agents worker (Rust)**

You are inheriting a small Rust service that uses the beta Claude Managed Agents methods in Anthropic's SDK, all reached through `client.beta()`. It has two halves: an HTTP route that accepts webhook deliveries, and a loop that reads a session's server-sent events (SSE) stream. Here is what I would have liked to know on my first day.

The deployment needs `ANTHROPIC_WEBHOOK_SIGNING_KEY`. No line of our own code mentions the webhook signing secret, which confused me at first. We construct the client with `Client::from_env()`, and that constructor picks the secret up from the variable. When you set up a new host, copy the variable along with the binary.

The route itself does little. It collects the raw body and the headers of the incoming request and passes both to one method:

```rust
let event = client.beta().webhooks().verify(&body, &headers)?;
```

The stream loop has two known weaknesses that I did not get around to fixing.

First, it runs our custom tools (the functions that we execute when the agent asks) and our approval prompts directly inside the `match` on each event. Only one call is answered at a time, and while a reviewer thinks about an approval, no further event is read.

Second, the code after the loop reports the job as finished. That is wrong whenever `stream.try_next()` simply ran out of events or returned an error, because the stream can end or fail in the middle of a turn. The real signals are a `SessionStatusTerminated` event, or a `SessionStatusIdle` event whose stop reason is something other than `requires_action`.